No one at the city's parking authority runs Helm directly. Manifests are assembled with Kustomize and pushed with `kubectl apply`, including the ones that let Claude query the permit database. When a lookup fails, the developer finds check commands for Helm and Docker Compose and wonders which set is hers.

For a Claude Enterprise MCP tunnel deployed with `kubectl apply` (Kustomize included) or Argo CD, the Helm instructions apply wherever the tool has no instructions of its own. Unless a step says otherwise, those commands assume `values.yaml` and the name `mcp-tunnel`, so she begins with the pod check:

```bash
kubectl -n mcp-tunnel get pods -l app.kubernetes.io/component=gateway
```

Each pod should show `2/2` under `READY`. An install with a different name uses that name in place of `mcp-tunnel`. On a research preview tunnel, the instructions hold only for release 3.0.0 or later.